**We operate a self-hosted Claude Managed Agents server and don't want it holding megabytes for every MCP tool call. Which knob controls that?**

Lower `mcp.max_result_bytes`, which is one of the MCP server settings for your self-hosted Claude Managed Agents server. The server stores up to 8 MiB of a result from a Model Context Protocol (MCP) tool, and a smaller value for `mcp.max_result_bytes` makes it store less. Keep in mind that long results are shortened anyway, so the model might read only part of one even when the server has stored up to 8 MiB. Responses larger than 8 MiB are refused, with the model reading an error.